Updating Claude Code while it is running can leave old and new versions side by side, and v2.1.208 fixed two problems this caused for background sessions in the research-preview agent view. A running process that lost its binary to the update no longer needed a Claude Code restart, because it could fall back to the installed `claude` launcher or the newest version on disk. An idle session launched by a newer version was also never moved back onto an older binary. Both fixes concern the supervisor, the process that restarts background sessions.